An extension identifier is the unique name of a Model Context Protocol (MCP) extension, in the format `{vendor-prefix}/{extension-name}`. Under SEP-2133 (created 2025-01-21), a breaking change within an extension MUST use a new identifier. For example:

```
io.modelcontextprotocol/oauth-client-credentials
io.modelcontextprotocol/oauth-client-credentials-v2
```

The first line is the original name, and the second is the new name that a version with breaking changes would take. SEP-2133 has Final status and is kept as a historical record, with the current MCP specification as the authority on requirements.